**Q: If there's no thinking in a request, won't the option that clears old thinking blocks simply do nothing?**

It fails instead. The Claude API returns a 400 error when `context_management` asks for thinking block clearing and thinking is off for that request.

Thinking can be off in two ways. You may have sent `{"type": "disabled"}` to a model that accepts it, or you may have left out the `thinking` field on a model that doesn't think by default: Claude Opus 4.8, Opus 4.7, Opus 4.6, Sonnet 4.6, Opus 4.5 or Haiku 4.5. Either turn thinking on, or add thinking block clearing only to the requests that use thinking.